**Admin note: rolling out Claude Fable 5.2 on an Enterprise plan**

*Who decides.* On Claude Team and Enterprise plans, an owner controls which models are available to members. When someone reports that Claude Fable 5.2, Fable 5.1, or Fable 5 is missing, one possible cause is that the organization hasn't enabled that model.

*Default behavior for Fable 5.2.* On Enterprise plans, Fable 5.2 stays off until an admin enables it. That state doesn't last on its own for roles that already use Fable models. Seven days after launch, two changes happen unless an admin opts out first:

- Fable 5.2 is added to every role that has any Fable model enabled.
- Any default set to a Fable model moves to Fable 5.2.

Consider a role that has Fable 5.1 enabled and set as its default. If no admin acts, that role gains Fable 5.2 seven days after launch and its default becomes Fable 5.2. An admin who wants the role to stay as it is has to opt out before then.

*Standard seats need usage credits.* Enabling the model is not enough for standard seats on a seat-based Enterprise plan. Fable models aren't included in those seats' usage limits, and members can use them only if the organization has enabled usage credits, which pay for usage beyond what the plan includes.

*No promotional credit to budget around.* The one-time credit from July 2026, when Fable 5 moved to usage credits, was for eligible Pro subscribers and Team standard seats. Standard seats on seat-based Enterprise plans don't qualify for it, and no equivalent one-time credit exists for Fable 5.2 or Fable 5.1.